**The Auto-connect row on a test connector**

The **Auto-connect** row is where Enterprise Managed Auth setup opens on a connector in a Claude Team or Enterprise organization. To test, a builder adds the MCP server as a custom connector for the organization. At the URL of an existing Connectors Directory listing, the row appears only once Anthropic marks that listing as supporting Enterprise Managed Auth or enables it for the organization. A server already in the directory should therefore be added under a different URL, such as a staging deployment.